How much proof of identity should an organization demand from someone making a data subject request? The measures should be reasonable and scaled to how sensitive the data is, and the requester should not be asked for excessive documentation. The aim is to establish that the person really is who they say they are. Anthropic's Legal Productivity Plugin gives this guidance in its compliance-check skill, which supports legal workflows without providing legal advice.